**Q: My recurring task shows "Paused" and "By Claude", and I never touched it. Can it really do that?**

Yes. In Claude Desktop on third-party (3P) 19.28495.1 or later, an unattended run of a recurring scheduled task in the Code tab can pause its own task without asking, in every permission mode. The app notifies you, and the task's page shows **Paused** with **By Claude**. A deny or ask rule for `mcp__scheduled-tasks__update_scheduled_task` still applies.

The Claude tab has narrower conditions. In version 20.12914.0 or later, a run in **Auto** on macOS and Linux can also pause its own task without asking, if the safety classifier allows it.